# Timeline: taking the Claude Office add-in to AWS Bedrock

This is the order of events in the `claude-for-msft-365-install` setup wizard once the IAM role `ClaudeBedrockAccess`, which the add-in's users assume, has been created.

**Consent.** Bedrock uses the user's Entra token as the STS web identity, so `entra_sso=1` is set. That setting is what makes Azure admin consent (Step 2, per `commands/consent.md`) necessary.

**Manifests.** The org-wide values, such as `aws_role_arn`, `aws_region` and `entra_sso=1`, go into one manifest for each Office host, and each file is validated:

```bash
node "${CLAUDE_PLUGIN_ROOT}/scripts/build-manifest.mjs" office  manifest.xml         <key>=<value> ...
node "${CLAUDE_PLUGIN_ROOT}/scripts/build-manifest.mjs" outlook manifest-outlook.xml <key>=<value> ...
npx -y office-addin-manifest validate manifest.xml
npx -y office-addin-manifest validate manifest-outlook.xml
```

**Sign-in as the right admin.** The setup guide says that Bedrock's serverless models are on by default and the per-model access page is gone, yet each model is subscribed through AWS Marketplace on its first invocation by an identity with `aws-marketplace:Subscribe`, `ViewSubscriptions` and `Unsubscribe`. Users cannot trigger this, because `ClaudeBedrockAccess` lacks all three.

**Use-case form.** Anthropic models need one per account; a submission from the management account of an AWS Organization covers its member accounts. The admin fills it in if the console asks.

**Minute 0.** In the Bedrock console at `https://console.aws.amazon.com/bedrock/home?region=<aws_region>`, the admin opens a Claude 4.5+ model (for Outlook, Opus 4.7+ or Sonnet 5) in the playground and sends a test prompt.

**Minute 15.** A second prompt must also get a reply. The subscription finishes in the background, and the first answer can arrive even when it subsequently fails, for example because the account has no valid payment method for AWS Marketplace. The pair of prompts is repeated for each model that users should be able to select.